Berths at a marina close without warning when a pontoon needs repair, and the harbour office's chat tool must hear about it mid-conversation. Its developer rewrites the top-level `system` field each time, which invalidates the prompt cache for everything that follows.

Mid-conversation system messages add an instruction later in the conversation and leave the cached prefix unchanged. They run on select Claude models only, Claude Sonnet 5.5 and Claude Opus 5.6 among them, and two products offer them. With the Messages API, the app appends a message to `messages` at the point where the instruction begins to apply:

```json
{"role": "system", "content": "Pontoon C is closed. Offer berths on pontoon A."}
```

With Managed Agents, the app sends a `system.message` event instead. The feature is eligible for zero data retention, with restrictions for Covered Models, and for HIPAA readiness.